The purchasing clerk at a building supply company faxes orders to several vendors. Today he wants to go through his outgoing faxes rather than the ones he received, look at one closely, and remove another. He asks a coworker whether the fax plugin in Claude has anything for the outgoing side.

Fax.Plus, the cloud-based fax plugin in the Claude marketplace, lists four tools with "outbox" in their names:

- `list-outbox-faxes`
- `get-outbox-fax`
- `delete-outbox-fax`
- `bulk-update-outbox-faxes`

By name, they match his goals: one lists outbox faxes, one gets a single outbox fax, one deletes one, and one updates several in bulk. They appear separately from the similarly named `list-faxes`, `get-fax`, `delete-fax` and `bulk-update-faxes`. The Fax.Plus listing supplies only the names, so it does not say which fields a bulk update changes.